`CLAUDE_RUNNER_PRIMARY_REPO_URL`, `CLAUDE_RUNNER_PRIMARY_REPO_REVISION` and `CLAUDE_RUNNER_REPO_SOURCES` describe a session's git sources to the `spawn-runner` hook in Claude Code self-hosted environments, which are in public beta on Team and Enterprise plans. The first holds the URL of the session's first git source, for routing to a runner with that repository pre-warmed. The second holds that source's branch, SHA, tag or full reference name, and is empty when unspecified. The third is a JSON array of `{url, revision}` covering all git sources. The URL and the array are empty when the session has no git sources.